Avoiding downtime when swapping Claude Compliance API credentials depends on removing the old key last, because deletion applies on the next request with no grace period. First make a replacement carrying identical scopes, point the integration at it, and confirm that calls succeed. This rotation order holds for Compliance Access Keys and Console Admin API keys alike. For the Console type, creation while the Safety Cases API is available adds the Safety Cases scopes to the replacement.